`await foreach` is C#'s loop for async-enumerable sequences, and it cannot be applied directly to `client.Models.List()` in the Anthropic C# SDK for the Claude API. That method returns `Task<ModelListPage>`. A `Task<...Page>` is not async-enumerable, so the code fails to compile, and the mistake is a common one. Awaiting the task produces a page object, and iteration starts from there.

```csharp
// Does not compile:
// await foreach (var m in client.Models.List()) { Console.WriteLine(m); }

// Compiles:
var page = await client.Models.List();
foreach (var m in page.Items) { Console.WriteLine(m); }
```

`Items` holds one page of models; `page.Paginate()` covers every page.